**Moving Zoom video frames onto the WinForms UI thread**

Video frame events in a Zoom Video SDK WinForms app have to reach the UI thread before they are displayed. When `InvokeRequired` is true, the handler schedules itself again with `BeginInvoke(new Action(() => OnPreviewVideo(sender, e)))` and returns. Once it runs on the UI thread, `_selfVideoPanel.Image?.Dispose()` releases the previous image, and the PictureBox's `Image` is set to `e.Frame`. The Zoom plugin's UI Integration Guide shows this pattern in the `MainForm.cs` handler named `OnPreviewVideo`.